Priya maintains a small Model Context Protocol (MCP) server and has noticed that a protocol message it relies on is now marked Deprecated. She wants to know the soonest it could disappear from the specification, so that she can schedule the rewrite.

The MCP Feature Lifecycle and Deprecation policy answers this. Each deprecation sets a minimum deprecation window, normally at least twelve months, counted from the release of the revision carrying the deprecation as Current. Core Maintainers may remove the feature while preparing a release, but only once that window has elapsed. The earliest removal is the first revision released as Current on or after the window ends, and the deprecated registry lists it. Priya should migrate before then. The window can be shortened only for an active security risk, and never below ninety days.